`traceparent` is the request header that lets spans from the Claude API join a trace begun in the calling application. The Anthropic Go SDK sends it only when an OpenTelemetry propagator, the component that puts trace context onto requests, has been registered. OpenTelemetry for Go ships with none registered by default, so a Go application has to add one itself:

```go
otel.SetTextMapPropagator(propagation.TraceContext{})
```

Omit this call and the header is missing, which leaves API spans unable to join the trace.